A hobbyist extending the road trip planner from anthropics/claude-quickstarts wants to give the app one more piece of Claude Managed Agents infrastructure and wonders how many places need editing. The quickstart's CLAUDE.md lists three. First comes one more file in `agents/`, `environments/`, `vaults/` or `memory_stores/`, with that directory added to the apply line in `agents/setup.sh`. The line currently covers three directories, so a memory store would extend it like this:

```sh
ant apply --yes agents environments vaults memory_stores
```

Second is one more getter in `src/lib/resources.ts`, the module that reads resource IDs from `claude-lock.json`. Third is one more `archive` line in `agents/teardown.sh`, so that teardown includes the new resource along with the others.